**Loading claude.ai connectors next to `managed-mcp.json`**

Enterprises that used `managed-mcp.json` with Claude Code and also wanted claude.ai's cloud MCP connectors to load gained an option for that on May 22, 2026. Version 2.1.149 introduced a managed setting, listed as an enterprise feature, that loaded those connectors alongside the file. The setting is `allowAllClaudeAiMcps`.